**A workspace config value stored next to the API key**

A workspace config value supplies the `{workspace}` part of Anthropic Console trace links for Claude Managed Agents sessions. It is needed because the session object returned by the API has no workspace field. For any workspace other than the org's Default one, the value is the workspace's ID, which is visible in the Console URL bar. In this TypeScript example, `workspace` is read from the application's configuration and `session` is the result of `client.beta.sessions.create()`:

```ts
console.log(
  `https://platform.claude.com/workspaces/${workspace}/agents/sessions/${session.id}`,
);
```